Kwame manages the firewall at an engineering firm that restricts outbound network access. He allowed `claude.ai` months ago, yet developers report that the pages Claude Code publishes for them open at home but don't load on the office network.

The pages are artifacts, and allowing `claude.ai` alone doesn't cover them. The viewer on claude.ai loads each artifact from a sandboxed `*.claudeusercontent.com` origin, so an organization that restricts outbound access needs both entries on its allowlist:

```text
claude.ai
*.claudeusercontent.com
```

Artifacts can also load fonts and JavaScript libraries from third-party hosts. Typefaces can come from Google Fonts, and scripts from six public CDN hosts: cdnjs, Tailwind, jQuery, unpkg, Plotly, and selected paths on jsDelivr such as `/npm/`. Kwame adds the wildcard domain and reviews those hosts too. Claude Code's network access requirements give the full list.